**The life of a Claude Security knowledge document in the compliance feed**

A Claude Security scan project can hold knowledge documents, and the project's threat model is one example. The Claude Compliance API reports changes to these documents through its activity feed, `GET /v1/compliance/activities`, using four activity types.

The first, `claude_security_knowledge_document_created`, marks the arrival of a new document. Its object, `ClaudeSecurityKnowledgeDocumentCreated`, names the `actor`, the new document in `memory_id` (such as "mem_..."), the project in `scan_project_id` (such as "spj_...") and the workspace that the project belongs to in `workspace_id` (such as "wrkspc_...").

A change to an existing document appears as `claude_security_knowledge_document_updated`. The `ClaudeSecurityKnowledgeDocumentUpdated` object repeats those four fields and may add `memory_version_id`.

Going back to older text has a type of its own. When an earlier version is written back as the document's newest version, the feed shows `claude_security_knowledge_document_version_restored`. The `ClaudeSecurityKnowledgeDocumentVersionRestored` object holds `actor`, `memory_id`, `scan_project_id` and `workspace_id`, plus `restored_from_memory_version_id`.

Removal from the project is reported as `claude_security_knowledge_document_deleted`, with the object `ClaudeSecurityKnowledgeDocumentDeleted`. It too has `actor`, `memory_id`, `scan_project_id` and `workspace_id`, with one exception to plan for: `memory_id` is empty when the deletion did not return the document's ID.

Because all four types share `memory_id`, that field groups the events of a single document. A deletion with an empty `memory_id` cannot be grouped that way, although its `scan_project_id` still shows which project lost a document.